The request body matches the one that a contractor has used for other clients, yet Anthropic rejects it when he tries to move an orchard cooperative's harvest-planning workspace off its Amazon S3 bucket. The response reads `workspace_policy_violation`.

An organization-level rule is blocking it. The detach request for Enterprise Frontier Safeguards (EFS, in beta) sets `inference_data_privacy.safeguards_storage` to type `internal` and `inference_data_privacy.human_review` to type `enabled`. For a workspace that keeps Sealed Safety Data, Anthropic refuses that Admin API request under either of two conditions: the organization's policy requires customer-owned storage, or it requires Anthropic Human Review to be off.

The contractor should find out which requirement the cooperative's policy has and get that policy changed first. After that, he sends the detach request.